**How skills become visible across different clients**

Nothing in the Agent Skills specification says where a skill directory must be placed, since it covers only the directory's contents. Clients nevertheless need common ground if a skill installed by one is to appear in another without extra steps. A shared location has emerged for this purpose and is widely adopted among compliant clients: the `.agents/skills/` paths, such as `~/.agents/skills/` and `<project>/.agents/skills/`.